A size that should cost more, a colour that has been restocked and a sold-out option that needs turning off are all changes to the price or stock of variations on an Etsy listing. Such edits may cover a single option, a single combination or the entire grid of variations. The Claude marketplace plugin Variations & Personalization for Etsy handles them with its `change-option-prices` skill.